**Worked Example: One Weather Question Through the Go Tool Runner**

This example sends "What's the weather in Paris?" to `claude-opus-5-6` with the Anthropic Go SDK and prints the answer. It relies on `BetaToolRunner`, the SDK's beta tool runner. The runner carries out the tool use conversation loop itself, and it is the recommended choice over coding that loop manually. Assume that `client` is an SDK client and that `weatherTool` was already created with the `toolrunner` package.

```go
runner := client.Beta.Messages.NewToolRunner(
    []anthropic.BetaTool{weatherTool},
    anthropic.BetaToolRunnerParams{
        BetaMessageNewParams: anthropic.BetaMessageNewParams{
            Model:     "claude-opus-5-6",
            MaxTokens: 16000,
            Messages: []anthropic.BetaMessageParam{
                anthropic.NewBetaUserMessage(anthropic.NewBetaTextBlock("What's the weather in Paris?")),
            },
        },
        MaxIterations: 5,
    },
)

message, err := runner.RunToCompletion(context.Background())
if err != nil {
    log.Fatal(err)
}

for _, block := range message.Content {
    switch block := block.AsAny().(type) {
    case anthropic.BetaTextBlock:
        fmt.Println(block.Text)
    }
}
```

**Setup.** `NewToolRunner` takes two arguments: a slice of `anthropic.BetaTool` and an `anthropic.BetaToolRunnerParams`. The params combine the model, token limit and messages in `BetaMessageNewParams` with a `MaxIterations` value, here 5. The question itself is a text block from `NewBetaTextBlock`, wrapped by `NewBetaUserMessage` into a `BetaMessageParam`.

**Execution.** A single call to `RunToCompletion` keeps the loop going until Claude produces its final response. Two values come back, a `*BetaMessage` and an error.

**Output.** Each element of `message.Content` is a `BetaContentBlockUnion`. Calling `AsAny()` in a type switch narrows it, and the `anthropic.BetaTextBlock` case exposes `Text`. The non-beta `TextBlock` is the wrong type for this switch.